**I set `availableModels` under Organization settings > Claude Code > Managed settings and assumed it limited models for all our Claude Enterprise products. People still see other models in Cowork. Why?**

That list doesn't reach Cowork. An `availableModels` list set in Organization settings > Claude Code > Managed settings also applies to Claude Code cloud sessions, but it doesn't apply to Cowork or to the unified Claude experience.

To control which models are available in Cowork and the unified Claude experience, go to Organization settings > Models instead. That's the same page where Enterprise plan organizations set the default model. A `managed-settings.json` file on a device is a separate case: it applies only to sessions running on that device, including local Cowork tasks.